**Can an admin browse what people typed to Claude in Slack?**

An admin who wants a screen listing each message that colleagues have sent to Claude in Slack will not find one. That view is missing from Slack and also from the organization's admin settings for Claude Tag, the product that puts Claude in a team's Slack channels. The absence of such a page does not make channel conversations hidden: threads are open to everyone in the channel, and Enterprise organizations with the Compliance API enabled can read session transcripts through that API.